**The `skill_activated` event in Claude Code**

`skill_activated` is an OpenTelemetry event that records every skill invocation in Claude Code. Its `skill.name` attribute identifies the skill, and `invocation_trigger` says whether a command, Claude, or a nested skill invoked it. To use the event, enable the OpenTelemetry logs exporter and set `OTEL_LOG_TOOL_DETAILS=1`, which records skill names verbatim instead of redacting them. The resulting data shows which skills to consolidate or retire.